On Monday, a university lab's purchasing officer sent a bank transfer covering a Claude API invoice in full. By Wednesday the invoice still isn't shown as settled, and he is considering emailing proof of payment or even sending the money a second time.

Waiting is the right move at this point. For a Claude API invoice paid by bank transfer, the invoice is marked paid automatically once the full amount is received, and processing can take around five business days. Two days in, the status may simply not have caught up. The one thing worth verifying is the figure he sent, because the transfer must match the invoice amount exactly. A payment short by even a few cents isn't applied, and the invoice remains past due until the rest arrives.